A marina's berth-reservation assistant is ready except for its tunnel, and the developer cannot find a login flag on the provisioning command. None of its options takes a key or password.

Credentials come from the environment. For MCP tunnels on Claude Platform (research preview), `setup init` authenticates through Workload Identity Federation (WIF), and it reads these variables:

- `ANTHROPIC_FEDERATION_RULE_ID`
- `ANTHROPIC_ORGANIZATION_ID`
- `ANTHROPIC_WORKSPACE_ID`, which is optional
- exactly one of `ANTHROPIC_IDENTITY_TOKEN_FILE` or `ANTHROPIC_IDENTITY_TOKEN`

The identity token must come from one of the last two variables, neither both nor none. The tunnels endpoints require an access token with the `workspace:manage_tunnels` scope obtained through WIF, and Admin API keys are not accepted. A tunnel in Claude Enterprise has its own credentials, so this list is for Claude Platform.